The simple names `BatchCreateParams` and `BatchResultsParams` each refer to two classes in the Claude Java SDK, one in the non-beta package and one in the beta package for Message Batches (asynchronously processed Messages API requests). Picking the wrong one is an easy mistake. The import has to match the client path, so code calling `client.beta().messages().batches()` uses these lines:

```java
import com.anthropic.models.beta.messages.batches.BatchCreateParams;
import com.anthropic.models.beta.messages.batches.BatchResultsParams;
```